**What cloud session diffs are computed from**

Raw git blob content is the input for the diffs that Claude Code shows when you review a cloud session's changes in the diff view. This matters if your repository customizes how git produces diffs, because that customization isn't used there. Specifically, the repository's configured diff drivers and `textconv` filters don't apply to what the diff view displays.